**Q: What error type do calls in the Anthropic Rust SDK return?**

Right now I `?` everything upward. I'd like to treat errors that the Claude API sends back differently from other failures.

**A:** Every failed call gives you a `CallError`. Errors reported by the API arrive in its `CallError::Api` variant, and the inner error's `kind()` tells you which sort it is. A match guard lets you pick out one kind and pass everything else along. This example singles out a rate limit by comparing against `ApiErrorKind::RateLimit`:

```rust
match client.messages().create(params).await {
    Ok(message) => println!("{}", message.text()),
    Err(CallError::Api(error)) if error.kind() == ApiErrorKind::RateLimit => {
        eprintln!("Rate limited: {error}");
    }
    Err(error) => return Err(error.into()),
}
```

Since the Rust SDK is in beta, minor releases before version 1.0 can include breaking changes.